A service written in Java, C#, Go, PHP or Rust on Claude Platform on AWS can produce an end customer's Verification Portal enrollment link through a beta SDK method that wraps `POST /v1/user_profiles/{id}/enrollment_url`. Capitalization varies by language. Java calls `client.beta().userProfiles().createEnrollmentUrl()`, while PHP capitalizes the acronym in `$client->beta->userProfiles->createEnrollmentURL()`. Rust uses snake case with `client.beta().user_profiles().create_enrollment_url()`. C# has `client.Beta.UserProfiles.CreateEnrollmentUrl()`, and Go swaps the verb for `client.Beta.UserProfiles.NewEnrollmentURL()`.